**Q: Claude Tag started working with my personal connectors and I changed my mind. How do I cancel?**

Find Claude's message in the channel saying that it is going to use your connectors, and select **Stop** under it. That stops the task.

This control applies to tasks that use personal connectors, the tools such as a calendar, inbox, or issue tracker that you set up in your own Claude account. Claude acts under your name in them and can make changes. You also have an earlier chance to decline: before using your connectors in a channel, Claude shows a prompt only you can see, and choosing Don't allow keeps it from using them for that request.